A hobbyist has wired up a talking helper for his workshop, but the pause between his question and the spoken reply is long enough that he stops using it. He wants a worked example that shows how to shorten that wait.

The ElevenLabs <> Claude cookbook addresses this. It lives in the `third_party/ElevenLabs` folder of the anthropics/claude-cookbooks repository on GitHub. The cookbook demonstrates how to build a low-latency voice assistant, meaning one with little delay before it answers, by dividing the work: ElevenLabs handles the speech processing and Claude supplies the responses. It optimizes progressively for real-time performance, so he can follow the improvements one after another. To begin, he moves into the cookbook's directory:

```bash
cd /path/to/claude-cookbooks/third_party/ElevenLabs
```